# Generated and hand-written code in the Anthropic SDK for Ruby

Most of the code in the anthropics/anthropic-sdk-ruby repository is produced by a generator. A contributor may still change it by hand, and such modifications are persisted between generations. The cost is that a manual patch can end up in a merge conflict with changes that come from the generator.

Two directories are outside the generator's reach. It never modifies the contents of `lib/anthropic/helpers/`, and it never modifies the contents of `examples/`. For the second directory, CONTRIBUTING.md adds that files can be freely edited or added to.

An example is a Ruby script that loads the library from the checkout with a relative require. Its opening lines are:

```ruby
#!/usr/bin/env ruby
# frozen_string_literal: true

require_relative "../lib/anthropic"

# ...
```

The script is marked executable and then run against the API:

```bash
$ chmod +x './examples/<your-example>.rb'

# run the example against your api
$ ruby './examples/<your-example>.rb'
```

Style in the repository is handled by two tools, divided by file extension. Files matching `*.rb` are both linted and formatted by rubocop. Files matching `*.rbi` and files matching `*.rbs`, which are the ones the library's type checkers verify, are formatted by syntax_tree. An example script has the `.rb` extension, the kind of file assigned to rubocop rather than syntax_tree.